**Asking about a chart in a PDF**

A developer with a financial report may want to know what a chart or diagram shows. That question can go straight to an active Claude model such as `claude-opus-5-6`, and the answer may combine what appears in the graphic with what the text says. This works because each page reaches the model as an image under the Claude API's PDF support, which is subject to the same limits as other vision tasks.